**Troubleshooting Agent Skills support in your agent**

These entries cover three problems that can appear after a skill has been activated, meaning its `SKILL.md` instructions have been delivered into the conversation.

**Symptom: the agent stops following a skill partway through a long session, and no error appears.**
Check whether the agent truncates or summarizes older messages when the context window fills up, a process called context compaction. If the skill's instructions were pruned, the model carries on working but no longer has the specialized guidance, and the loss is silent. Skill instructions are durable behavioral guidance, so exempt them from pruning. One common fix is to flag skill tool outputs as protected so the pruning algorithm passes over them. Another is to wrap skill content in structured tags such as `<skill_content>`, which compaction can use to recognize and preserve it.

**Symptom: a permission dialog appears each time the skill refers to one of its own scripts or reference files.**
The agent's permission system is gating file access to the skill's directory. Add skill directories to the allowlist so the model can read bundled resources without asking the user to confirm. Until then, the flow is interrupted for every skill that ships resources beyond `SKILL.md`.

**Symptom: identical skill instructions show up more than once in the conversation.**
A skill was loaded again, by the model or by the user, while it was already in context. Consider tracking which skills have been activated during the current session; the agent can then skip re-injecting any that are already present.